# Get Chat Project Usage: minimal curl call

The Get Chat Project Usage endpoint of the Claude API, which returns activity per chat project, can be called from curl with only its URL and two headers:

```bash
curl https://api.anthropic.com/v1/organizations/analytics/apps/chat/projects \
    -H 'anthropic-version: 2026-10-21' \
    -H "Authorization: Bearer $ANTHROPIC_API_KEY"
```

No query parameters appear in this call, since all of them are optional. The shell variable `ANTHROPIC_API_KEY` holds an API key with the `read:analytics` scope, and the organization needs a Claude Enterprise plan.